Cloud environments in Claude Code supply environment variables and network secrets to the cloud threads of a Claude project. A project is an ongoing conversation where Claude coordinates related work by starting a thread per task, and a cloud thread is one that runs as a cloud session instead of on your computer. Configure the cloud environment to give those threads the variables and network secrets they need. Projects are available in public beta on Pro, Max, Ultra, Team, and Enterprise plans.